**Cheaper, but less steady from run to run**

Passes ranged from 42 to 46 of 57 across five runs of the cheaper configuration, while the original one stayed between 43 and 44. The average slipped too: 74.3% on three fresh confirmation runs versus 76.0%, under the search's own floor of 43 tasks and barely inside the 2-point band, with 0.14 of a task to spare. The cheaper setup was Claude Sonnet 5 at `low` effort plus a prompt edit, replacing Claude Opus 5 at default effort. It emerged from Anthropic's first tau2-bench retail run of `hillclimb`, a Claude API skill command, on September 6, 2026.